Each Monday, a senior revenue accountant starts a fresh conversation with Claude about new contracts. She re-explains her company's accounting policy, lists the columns she needs, and describes what an ordinary deal looks like. She has started keeping that explanation in a text file to paste in.

A project in Claude Cowork replaces the paste-in file. When she creates a project from her revenue recognition (rev-rec) folder, three things stay attached: the accounting policy, the field list and the standard-deal patterns. Those are what contract to ledger extraction depends on, since Claude pulls the listed ASC 606 fields from executed contracts and flags any that don't match a standard pattern as her policy memo defines it. She first gathers the executed PDFs, the intake template and the policy memo in the folder, then creates the project from it.